Reading through a decoded agent token, a developer at a vinyl record pressing plant finds her own sign-in server's address among Anthropic's values. She emails the customer to ask where they entered it, and the customer has no idea.

The value came from her side. In a workload authorization grant, the JWT that identifies an agent in Claude Managed Agents (in beta, available by request), `aud` is the one claim whose value comes from the receiving server's metadata. Anthropic or the customer sets all the others. It is an array that contains only the authorization server's issuer URL, exactly as the metadata writes it:

```json
{
  "aud": ["https://auth.example.com"]
}
```

When verifying, the server checks that `aud` is exactly its own issuer, either as a string or as the only item in an array.